A final `DROP DATABASE` ends every backup test in self-hosted Claude Managed Agents by removing the second database that the backup was loaded into. On Kubernetes, a database administrator runs it as SQL:

```sql
DROP DATABASE <database>_restored;
```

On Docker Compose, it goes through `psql` in the `postgres` container, which sets `$POSTGRES_USER` and `$POSTGRES_DB`:

```bash
docker compose exec -T postgres sh -c 'psql -U "$POSTGRES_USER" -d postgres -c "DROP DATABASE ${POSTGRES_DB}_restored"'
```